The Zoom plugin for Claude, in Anthropic's knowledge-work-plugins repository, addresses a common Meeting SDK question: "How do I hide passcode / meeting info / invite URL in Meeting SDK?" Its reference says answers should cover what official SDK flags and APIs support and what they do not. If the goal is not leaking the passcode, the most reliable approach is usually to use meeting settings that reduce exposure, avoid displaying it in one's own UI, not log it client-side, and not render invite UI where one controls that surface, as in the npm-based Component View.